Food banks using a volunteer-rota assistant have agreed to cover their own Claude costs, and the developer needs Anthropic to know about the product. That means registering an OAuth app for Linked billing (beta), using an account with the Admin role in the Claude Console.

1. Go to the OAuth apps page at platform.claude.com/customers/oauth-apps and click **Create**.
2. Type the app's name and its redirect URI, the address in the product where the browser arrives after a customer approves.
3. Check that **Bill and link to organizations** is selected under **What the app can do**. This option gives the app the `billing:attribution` scope, which is what lets it bill customers.
4. Tick **I accept Linked Billing Terms on behalf of** the organization.
5. Click **Continue**.

The dialog then moves on to client authentication.